**Q: Can I get an overview of the per-group Claude Code managed settings without knowing each group's ID up front? I'm using the Anthropic TypeScript SDK.**

Yes, with `list` on the beta `rbacGroups` resource, which needs no group ID:

```ts
const page =
  await client.beta.organization.claudeCode.managedSettings.rbacGroups.list({
    ...params,
  });
```

The method sends GET /v1/organizations/claude_code/managed_settings/rbac_groups and lists the managed settings of RBAC (role-based access control) groups. It returns `BetaClaudeCodeRBACGroupManagedSettingsSummariesPageCursor`, a cursor-paginated page of summaries. For the settings of one specific group, call `rbacGroups.retrieve(rbacGroupID, { ...params })`, which returns `BetaClaudeCodeRBACGroupManagedSettings` instead of a summary page. In both calls `params` stands for the request parameters.